# Working with `Organization` records in Common Room

An `Organization` record represents an account that is already in Common Room. The Common Room Prospector usage guide, part of the prospect skill in the partner-built Common Room plugin (GitHub repository anthropics/knowledge-work-plugins), gives the origin of these records as the Common Room workspace, where each has a full profile and a signal history. The contrasting type, `ProspectorCompany`, covers net-new companies and draws on Common Room's external data graph.

The two types also differ in what they expose. The guide sums up the fields of an `Organization` as everything, naming signals, scores, CRM data, RoomieAI and community activity. RoomieAI is one of the plugin's research sources. A `ProspectorCompany` has a shorter list of fields: company name, domain, size, industry, capital raised, revenue and location. Signals and scores are absent from that list.

Two sample requests show when `Organization` is the likely choice. One is "Which of my accounts are showing buying signals?" and the other is "Show accounts that haven't engaged in 90 days". Both concern accounts the user already has, and both ask about activity of the kind found in a workspace record's signal history.

Once Claude is querying `Organization` records, a default applies to scope. The guide instructs Claude to limit such queries to the user's segments, called "My Segments", and it counts the failure to do so among its common pitfalls. For the request about accounts that have not engaged in 90 days, the default is therefore a query on `Organization` records within the user's own segments.